Heartbeats, work item acknowledgments, skill downloads and the final stop of each item are among the tasks that an SDK worker handles for self-hosted Claude Managed Agents (beta). If you want more control and write the worker yourself, these tasks become yours. The `environments` directories in the anthropic-sdk-python, anthropic-sdk-typescript and anthropic-sdk-go repositories show how the SDK workers do them. Your own code makes its calls straight to the Environments Work endpoints.